# How to build the request path for a session thread's events in the Claude API

The Claude API's beta sessions reference offers two ways to get the events of a session thread: as a list or as a stream. These steps assemble the method and path for either one.

**Step 1: Gather two identifiers.** A session thread is addressed by the ID of its session together with its own thread ID. They fill the placeholders `{session_id}` and `{thread_id}`, in that order, in a prefix that both endpoints share:

```
/v1/sessions/{session_id}/threads/{thread_id}
```

**Step 2: Decide whether to list or to stream.** To have the thread's events listed, use the endpoint named List Session Thread Events. Append `/events` to the prefix and send a `GET` request:

```
GET /v1/sessions/{session_id}/threads/{thread_id}/events
```

When the events should be streamed, the endpoint to call is Stream Session Thread Events. It also uses `GET`, with `/stream` appended to the same prefix:

```
GET /v1/sessions/{session_id}/threads/{thread_id}/stream
```

**Step 3: Check the finished path.** The session ID belongs after `/v1/sessions/` and the thread ID after `/threads/`. Exactly one segment follows the thread ID, either `events` for the list or `stream` for the stream.

A program that already lists a thread's events can be pointed at the streaming endpoint for that same thread by keeping `GET` and both IDs and changing the last path segment from `events` to `stream`. Both endpoints belong to the beta section of the Claude API reference.